An IT administrator at a construction company reviews every plugin's tool list before the finance team adds it to Claude. For a finance data plugin, he is writing down which workspace items the listed tools can delete, so that the team knows ahead of time.

For Aleph, the Claude Marketplace listing includes `delete_automation`, `delete_block`, `delete_custom_skill`, `delete_folder` and `delete_spreadsheet`, whose names cover automations, blocks, custom skills, folders and spreadsheets. Two more concern MCP (Model Context Protocol) connectors, and they appear as distinct entries: `delete_mcp_connector` and `delete_allowed_mcp_connector`. The administrator records both names, since they differ only by the word "allowed". These seven are part of a longer list for Aleph, which also has deletion tools for dashboards, dimensions and mappings.